At a chemistry startup, the person who owns the company's Claude organization has been posting reminders in the team channel that ask researchers not to send comments back when a conversation gets halted. New hires keep missing the reminders.

A setting does this job. In Claude Science, when Claude's safeguards pause a chat, a member can send safety feedback. That feedback includes a copy of the conversation and goes to Anthropic for future improvements to its safety systems. An Owner of a Team or Enterprise organization can take away researchers' ability to give feedback by opening **Organization settings** > **Data and privacy** and turning off the **Rate chats** toggle. With the toggle off, she no longer depends on each researcher reading her channel messages.